Anthropic's matching script for Enterprise Frontier Safeguards (EFS), together with its instructions, is supplied by a platform's Anthropic account team. It's used to match a customer against the EFS eligibility list. Running the script is one option, and applying the rules in its instructions with the platform's own tools is the other. The match takes place on the platform's own systems, and the check sends Anthropic neither the customer list nor any customer's name.